**Briefing: Anthropic's January 26, 2026 launch of MCP Apps in Claude**

*What was announced.* Anthropic brought interactive connectors to Claude, powered by MCP Apps, an extension to the Model Context Protocol (MCP). Users can open work tools within a Claude chat and interact with them there, with no need to change tabs. The announcement was headed "Your favorite work tools are now interactive connectors inside Claude," and it put Asana, Slack and Figma first among its examples.

*Which tools were listed.* Nine tools were named as usable directly in Claude:

1. Amplitude
2. Asana
3. Box
4. Canva
5. Clay
6. Figma
7. Hex
8. monday.com
9. Slack (from Salesforce)

*What was still pending.* A Salesforce connector appeared separately under "Coming soon" and was not one of the nine. Anthropic said it would bring enterprise context to Claude with Agentforce 360, enabling teams to reason, collaborate and act from a single, connected interface. Slack, which the list attributes to Salesforce, was already among the available tools.

*Who can use them.* Anthropic stated that interactive connectors are available in Claude on mobile, web and desktop. Six plans are covered: Free, Pro, Max, Ultra, Team and Enterprise. The connectors are also available on Claude Cowork.